**Stacking beta values on a memory store endpoint**

*I'm building a raw HTTP client for Claude Managed Agents. I figured newer betas layer over the base one, so memory store requests would carry the Managed Agents value plus the memory value. Correct?*

They don't layer here. On memory store endpoints, `agent-memory-2026-07-22` replaces `managed-agents-2026-04-01`. A request to those endpoints that sends the two together is rejected with status 400. Your client should send the memory value alone:

```
anthropic-beta: agent-memory-2026-07-22
```

If the client applies `managed-agents-2026-04-01` to everything by default, remove it for memory store endpoints. Keep it for session calls, including the one that attaches a memory store to a session. Managed Agents is in beta, so those calls still depend on that header.